**Installing Claude Code plugins without git or npm**

A plugin for Claude Code, Anthropic's agentic coding tool, can be installed with no git and no npm involved, provided it is available as a zip over HTTPS. SHA-256 pinning may be applied to that zip but is not required. Claude Code has supported this route since release 2.1.224, which added it as the `archive` plugin source.